**Could someone paste a complete, realistic tool definition for the Claude API? I learn better from examples than from field lists.**

Here is a typical one, a weather lookup:

```json
{
  "name": "get_weather",
  "description": "Get current weather for a location",
  "input_schema": {
    "type": "object",
    "properties": {
      "location": {
        "type": "string",
        "description": "City and state, e.g., San Francisco, CA"
      },
      "unit": {
        "type": "string",
        "enum": ["celsius", "fahrenheit"],
        "description": "Temperature unit"
      }
    },
    "required": ["location"]
  }
}
```

Read it from the outside in. The top level holds `name`, `description`, and `input_schema`. The schema is a JSON Schema of type `object` with two string properties, each carrying its own description. `location` appears in `required`, so it is mandatory. `unit` is optional, and its `enum` lists the two allowed values, `celsius` and `fahrenheit`.